**Q: What's a simple way to structure a back-and-forth chat loop with the Anthropic Python SDK?**

Hold one `messages` list for the conversation. On each turn, append the user's message, send the entire list, and append the assistant's reply. The Claude Messages API is stateless unless you use a message thread, so this list is what carries the context.

```python
import anthropic

client = anthropic.Anthropic()
messages = []

def send(user_message):
    messages.append({"role": "user", "content": user_message})
    response = client.messages.create(
        model="claude-opus-5-6",
        max_tokens=16000,
        system="You are a helpful assistant.",
        messages=messages,
    )
    assistant_message = next(
        (b.text for b in response.content if b.type == "text"), ""
    )
    messages.append({"role": "assistant", "content": assistant_message})
    return assistant_message

send("My name is Alice.")
send("What's my name?")
```

The second request includes the first exchange, so Claude Opus 5.6 can answer with "Alice".